Toolpath generation for a machine shop's quoting agent normally takes minutes, but some jobs never come back. The developer set a ten-minute cap and expected the agent on `claude-opus-5-6` to abandon the job then. It asks to pause again.

The cap belongs to the wait tool of async tools on the Claude Messages API:

```json
{ "type": "wait_20261101", "name": "wait", "max_wait_seconds": 600 }
```

The time limit for holding a `wait` call, meaning leaving it unanswered, is the smaller of `max_wait_seconds` and the `timeout_seconds` that Claude puts in its input. A request for 900 seconds yields 600, and one for 120 yields 120. With neither set there is no limit, so the application should consider one of its own. The application applies the limit; the API doesn't.

The limit covers one wait only, and Claude can call `wait` again. To give up on a job that never finishes, the application ends that running call early.